The research summary template in the clinical-trial-protocol skill, from Anthropic's anthropics/healthcare GitHub repository, specifies what to report on comparable trials and on regulation:

```markdown
## Similar Clinical Trials
[List top 5-10 similar trials with NCT ID, title, phase, status, key findings]

## FDA Regulatory Pathway
- **Recommended Pathway:** [510(k), PMA, De Novo, IND, NDA, BLA, etc.]
- **Regulatory Basis:** [Rationale for pathway selection]
- **Key Requirements:** [Major regulatory considerations]
```

An NCT ID is a trial's identifier, such as "NCT04267848". The pathway list is illustrative, and the recommendation comes with its rationale and key requirements.